**I work at a small foundation and we don't have a big team of engineers or data scientists. I gather the McGovern Foundation's thinking on AI is meant to include organizations like ours. Have I got that right?**

Yes, according to Anthropic's case study on the Patrick J. McGovern Foundation (PJMF). The foundation follows a human-in-the-loop philosophy, meaning that it builds AI tools to augment human expertise rather than replace it. The case study says this philosophy makes sophisticated analytical capabilities accessible to organizations of all sizes, not just those with large technical teams. PJMF itself is one of only a few private foundations with in-house engineers and data scientists, and it built Grant Guardian, its Claude-powered tool for reviewing nonprofit finances, for the whole philanthropic sector.